The script of a dynamic workflow (beta) executes inside the process of your self-hosted Claude Managed Agents server, and no other agent-written code does. An agent writes this script to start many agents and combine their results. An interpreter keeps the script away from files, the network, other programs, environment variables, credentials and other sessions. The interpreter itself has no sandbox around it, so leave dynamic workflows on only if your organization accepts agent-written code running outside a sandbox.